**Publish to org** is the button that sends your Claude plugin to your organization's library on a Team or Enterprise plan. To use it, go to your plugins list at claude.ai/customize/plugins/yours, open the plugin, and select **Publish to org** at the top of its page. What follows depends on the **Publishing** setting an Owner chose; when that setting is **Off**, the button doesn't appear.